**Chats and sessions: the owner-controlled tag setting**

**Chats and sessions** is set per tag by an owner, on the claude.ai tags page at https://claude.ai/admin-settings/tags. Once it is **Optional** or **Required**, members can tag a chat or session that isn't in a project. A Usage and Cost Analytics API report with chat and session tags needs a tag configured like this before it is run. Such reports are in beta and limited to eligible Claude Enterprise organizations.